**Porting note: moving a Claude in Microsoft Foundry client from Ruby to TypeScript**

A prototype written in Ruby calls Claude in Microsoft Foundry and authenticates with Microsoft Entra ID tokens. Its replacement will be in TypeScript. Two parts of the setup do not carry over.

**The SDK package.** Ruby installs Anthropic's general SDK, with no separate Foundry package:

```bash
bundle add anthropic
```

Python (`pip install -U "anthropic"`) and PHP (`composer require "anthropic-ai/sdk" "guzzlehttp/guzzle:^7"`, which also brings in Guzzle 7) follow that pattern too. TypeScript does not. It has a package made for Foundry:

```bash
npm install @anthropic-ai/foundry-sdk
```

Had the rewrite gone to C# or Go, a dedicated package would also have applied: `dotnet add package Anthropic.Foundry` or `go get github.com/anthropics/anthropic-sdk-go/v2/foundry`.

**The Entra ID tooling.** In Ruby, Entra ID authentication works by passing the client a token provider. The provider that Anthropic documents for Ruby obtains its tokens from the Azure CLI, so the prototype's machines had the CLI installed. Outside that case the Azure CLI is an optional prerequisite, useful for getting an Entra ID token with `az account get-access-token`.

TypeScript's Entra ID setup calls for the Azure Identity library:

```bash
npm install @azure/identity
```

The counterparts in other languages are `azure-identity` for Python, `github.com/Azure/azure-sdk-for-go/sdk/azidentity` for Go, `com.azure:azure-identity` for Java (latest Maven Central version), and `cargo add anyhow azure_core azure_identity` for Rust.

**Result.** The TypeScript project lists two npm dependencies for this integration: the Foundry SDK package and the Azure Identity library.